**Models seem to change constantly, and I'm tired of reworking our app every time we switch. If we go through Ramp Router, am I right that we could change models without a rebuild?**

That matches what Ramp Router's Claude Marketplace listing describes. Ramp Router is an AI router powered by Claude that gives businesses one endpoint for leading AI models, and the listing says that as models change, businesses can keep the same integration and choose the options that work best for them. Under the heading "Adapt as models change," it says you can try new supported models and update your model choices without rebuilding your application. The promise applies to models that Ramp Router supports, so a newly released model becomes an option this way once it is among the supported ones.